**Plugin timestamps do not reveal a new marketplace default**

Monitoring that compares each plugin's `updated_at` will miss a change in the default installation setting of its marketplace, because those timestamps are untouched and no per-plugin event is generated. In the Plugins API for Claude Enterprise, a rerun that sends the stored value again does nothing at all. A first-ever write is different: a marketplace with no default on record reports `not_available` while holding no setting, so even sending `not_available` registers as a change. Each real change to `default_installation_preference` is recorded once, as a `marketplace_updated` event.